**Finding the default configuration for agent tools (Anthropic Terraform provider)**

The resolved default configuration for agent tools can be read from the Anthropic Terraform provider, currently a public beta, in an attribute named `default_config`. Beside it is a second attribute, `configs`, which is a list rather than a single object. Both are read-only, and together they make up `items.tools.agent_toolset_20260401` in the `anthropic_beta_agents` data source.

```text
items.tools.agent_toolset_20260401.default_config  (Attributes)
items.tools.agent_toolset_20260401.configs         (Attributes List)
```